On the beta `MessageCreateParams`, `add_beta()` is the call that puts a feature's beta header on a Claude API request made with the Rust SDK (the `anthropic` crate, in beta). The SDK does not work out the header from the fields that are set. A call to `.fallbacks(...)`, which configures server-side refusal fallbacks, therefore leaves the header off until the feature's beta name is passed explicitly.

```rust
use anthropic::types::beta::messages::BetaFallbacksParam;

let params = params
    .fallbacks(BetaFallbacksParam::Default)       // sets the field only
    .add_beta("server-side-fallback-2026-07-01"); // adds the header
```